Which key, bucket and retention settings govern a customer's data depends on the workspace that handled the request. Consider a company on Claude Platform that finished setting up a customer-held bucket for Enterprise Frontier Safeguards but left one service pointed at an older, general-purpose workspace. That service's requests for the customer are still accepted, yet the older workspace's settings are the ones applied to the data. The fix is to move that traffic to the customer's linked workspace, the one created exclusively for them.